**What Claude receives when a calculation fails**

If Claude asks for a division by zero or sends a malformed expression, the calculator in the April 3, 2024 Claude Cookbook recipe replies with the text "Error: Invalid expression", and that text is delivered as the tool result in place of a number. The Python program keeps running. This behavior comes from an `except` clause in the `calculate` function that covers `SyntaxError`, `ZeroDivisionError`, `NameError`, `TypeError` and `OverflowError`. The clause guards an `eval` call that the recipe marks as bad practice, recommending a math parser or `ast.literal_eval` for production.

```python
except (SyntaxError, ZeroDivisionError, NameError, TypeError, OverflowError):
    return "Error: Invalid expression"
```